**SOAR and Agentic SOAR compared**

Security Orchestration, Automation, and Response (SOAR) platforms are in use by security teams today. Anthropic's Zero Trust for AI agents guide calls Agentic SOAR their next generation. The table sets out how the guide characterizes each.

| | SOAR | Agentic SOAR |
|---|---|---|
| Place | Today's platforms | The next generation of SOAR |
| Function | Integrates and coordinates separate security tools, automates repetitive tasks, and streamlines incident and threat response workflows | Adds adaptive capabilities that respond to novel situations |
| What the addition allows | Not applicable | Flexibility beyond existing playbooks, and the adaptability to address malicious AI-driven attacks directly within seconds |

The guide lists response actions that an Agentic SOAR system could take against suspicious traffic or behavior. At the network or system level, it could quarantine or isolate automatically. At the user or resource level, it could adjust access control dynamically. It could also terminate sessions and revoke credentials. All of these would be executed through the identity-based isolation and short-lived-credential infrastructure built in Part III of the guide.

Those capabilities carry risk. The guide describes them as powerful and says their blast radius, meaning the extent of what they can affect, can be significant. It therefore applies the same Zero Trust principles to defensive agents as to other autonomous systems: their integrity is verified, their blast radius is limited, and their escalation paths to humans are clear. Monitoring and audit cover them too. A defensive agent's actions should be logged, traced and reviewed like those of any other agent, both for accountability and so that the defense can be improved over time.